**Send the task first, or connect to the stream first?**

*I'm writing my first client for Claude Managed Agents (beta) with dynamic workflows, using the Python SDK. What order do the calls go in, and how does the loop know to stop?*

Connect first. Open the session's event stream, then send the `user.message` that carries the task text:

```python
with client.beta.sessions.events.stream(session.id) as stream:
    client.beta.sessions.events.send(
        session.id,
        events=[{"type": "user.message", "content": [{"type": "text", "text": task}]}],
    )
```

Iterate over `stream` inside that block. The loop has two exits: a `session.status_idle` whose `stop_reason` is `end_turn` while no workflow run is open, or `session.status_terminated`. A run counts as open from `workflow_run.created` until `workflow_run.status_ended`. Every other idle leaves the loop waiting, so `budget_reached` and `retries_exhausted` need handling in your own code.